CAISey, the assistant of CAIS, does not always return figures when asked about a household, according to `ask-caisey.md` in Anthropic's Claude for Financial Advisors plugin. It may instead list the households whose names match and ask which one is meant. The file reports that CAISey has done this even when the question named the household exactly as CAIS records it.